**A colleague told me the Snyk Security plugin for Claude has eleven tools, and that not all of them are scanners. Is that accurate?**

Your colleague is correct on both points. The Snyk Security listing in the Claude marketplace shows eleven tools in total. Six concern scanning and bills of materials: `snyk_code_scan`, `snyk_sca_scan`, `snyk_iac_scan`, `snyk_container_scan`, `snyk_sbom_scan` and `snyk_aibom`. The other five are these:

```
snyk_version
snyk_auth
snyk_logout
snyk_trust
snyk_send_feedback
```

All eleven identifiers begin with the prefix `snyk_` and are written in lowercase with underscores between words.